CoCounsel is the AI legal platform of Thomson Reuters, and Thomson Reuters uses Claude to power it, according to Anthropic's December 9, 2025 article "How enterprises are building AI agents in 2026." Anthropic wrote that lawyers who once spent hours manually searching through documents can now access 150 years of case law and 3,000 domain experts in minutes.